**Who decides whether a tool gets called in a Claude API request?**

By default Claude decides, which corresponds to the type `auto`. To stop tool calls entirely, choose `none`. To demand a call to some provided tool, choose `any`, and to demand one specific tool by name, choose `tool`. All four are types of the Messages API parameter `tool_choice`.

```json
{ "tool_choice": { "type": "none" } }
```

Demanding a call isn't always possible. Some models, including Claude Opus 5.6 and Claude Sonnet 5.6, answer `any` and `tool` with a 400 error, and manual extended thinking (`thinking: {"type": "enabled"}`) rules both out on every model.